Swapping models was Yasmin's first idea. Her event-venue assistant, built on Claude Managed Agents, had no built-in way to link answers to clauses in the booking terms, so she planned to try `claude-sonnet-5-6`, then `claude-opus-5-6`, hoping that one would unlock it.

Changing the model cannot help. She is after citations, the Claude Platform feature that ties each claim to an exact passage in a supplied document, and its availability depends on the API. Every model supports citations in the Messages API, while Managed Agents does not offer the feature at all.

The fix is to send those questions through the Messages API with either model. In the Python SDK, the message content passed to `client.messages.create` includes a block like this one:

```python
{
    "type": "document",
    "source": {
        "type": "text",
        "media_type": "text/plain",
        "data": "Deposits are due on booking. Music ends at midnight.",
    },
    "title": "Booking terms",
    "citations": {"enabled": True},
}
```